**Decision guide: which Zoom Plugin connector fits the task?**

The Zoom Plugin for Claude bundles Zoom MCP (Model Context Protocol) servers, called connectors, that give Claude live tool access. Each has its own endpoint, its own purpose, and its own environment variable holding a bearer token. Match the task to the connector as follows.

**The task involves meetings, recordings, summaries, or meeting assets.** Use `zoom-mcp`, which serves Zoom-hosted MCP workflows for those items. Its endpoint is `https://mcp-us.zoom.us/mcp/zoom/streamable`, and its token belongs in `ZOOM_MCP_ACCESS_TOKEN`.

**The task involves Zoom Docs.** Use `zoom-docs-mcp` to create or retrieve Zoom Docs and for Markdown-based document workflows. It is reached at `https://mcp.zoom.us/mcp/docs/streamable` and takes its token from `ZOOM_DOCS_MCP_ACCESS_TOKEN`. Its host is `mcp.zoom.us`, whereas the other two connectors use `mcp-us.zoom.us`.

**The task is specific to Whiteboard.** Use `zoom-whiteboard-mcp` at `https://mcp-us.zoom.us/mcp/whiteboard/streamable`, with the token in `ZOOM_WHITEBOARD_MCP_ACCESS_TOKEN`.

**The right connector is unclear.** The plugin's CONNECTORS.md directs uncertain users to start with `/setup-zoom-mcp`.

**No connector is connected.** A command or skill may still mention connectors. In that case CONNECTORS.md says to carry on in standalone mode, the mode in which Claude works from the plugin's bundled Zoom skills and reference material, using the reference docs.

When gathering credentials, note what the plugin's example placeholders show. The main and Whiteboard variables are illustrated with a Zoom user OAuth access token, and the Docs variable with a Zoom Docs MCP access token.